In a `multiagent_20261001` config for Claude Managed Agents (beta), `advisor` is the opt-in member. A CreateAgent body that omits it from `multiagent` gets it disabled. Turning it on takes two things in the member object: `type` set to `"enabled"`, and a `model`, which is required once the advisor is enabled. Its siblings `workflows` and `subagents` have the opposite default and are enabled unless set to `{type: "disabled"}`. The config below therefore leaves workflows and subagents on and the advisor off:

```json
"multiagent": { "type": "multiagent_20261001" }
```